# Following one message through Inference hooks

Alice types "Summarize the attached report." in claude.ai on the web and attaches `q2-report.txt`. Her employer is a Claude Enterprise organization, which matters because Inference hooks are offered to no other kind of organization. It has connected an AI security server: its own HTTPS service that returns an allow or deny verdict for each governed request.

Inference doesn't begin right away. Anthropic first sends the server a signed `POST` called the prompt frame, marked `"type": "prompt"`. One governed inference request produces one such frame. The request stays on hold until the server answers or the verdict timeout runs out.

Three fields tell the server where the request came from and what it holds:

- `source` has two parts. `application` names the Claude product, here `"claude-ai"`, and `client` names the kind of app, here `"web"`.
- `model` is the public model identifier, for example `"claude-sonnet-4-5"`. It is null when the identifier isn't available.
- `messages` is the transcript up to the current model call.

Alice's sentence and her file share a single user message, as two content blocks:

```json
{
  "role": "user",
  "content": [
    { "type": "text", "text": "Summarize the attached report." },
    {
      "type": "attachment",
      "file_name": "q2-report.txt",
      "media_type": "text/plain",
      "size_bytes": null,
      "text": "Q2 revenue grew 14% quarter over quarter..."
    }
  ]
}
```

Both blocks have a `text` field, so the server uses each block's `type` to tell what Alice wrote from what the file contains. Having read them, it sends its verdict.